# Troubleshooting List Files (`GET /v1/files`) on the Claude API

**The request returns HTTP 400.** Read `error.details.error_code` in the response body. List Files has four codes that come with status 400:

- `claude_code_key_creator_not_member`
- `cmek_key_disabled`
- `cmek_key_network_blocked`
- `organization_on_hold`

All four share one status, so the status alone cannot tell them apart. The general HTTP errors that any Claude API method can return also apply, which means that a failure will not always carry one of these codes.

**A listed file is treated as downloadable when it is not.** Each file in the `data` array is a FileMetadata object, and its `downloadable` field tells you whether a download is possible. That boolean is optional and defaults to `false`, so code should read a missing value as "cannot be downloaded".

**A file has stopped being available for download.** Compare `expires_at` with the current time. It is an RFC 3339 datetime marking the moment when the file expires and becomes unavailable for download. For an upload made with `expires_in_seconds`, the moment is the upload time plus that value.

**The date parser fails on `expires_at`.** The field is optional and may be null. Null is the value for a file that does not expire, so handle it before parsing.

**It is unclear which headers the method takes.** List Files accepts two headers, `anthropic-version` and `anthropic-workspace-id`, and each of them is optional.